**Schema-shaped responses across cloud providers**

A team choosing where to run Claude can get JSON schema responses as a stable feature through several routes. On AWS, the options are Claude Platform on AWS, Amazon Bedrock and Amazon Bedrock (bedrock-runtime). On Google Cloud, both the Google managed and Anthropic managed forms of Claude Models on Google Cloud qualify. Microsoft Foundry and the Claude API complete the list. The feature available on all of them is structured outputs.